Marisol maintains a booking website for a chain of climbing gyms and has to add a waitlist. Her usual habit is to start typing and fix problems later, and she wants something that imposes order on the job from first question to final check.

The Feature Development Plugin fits that need. It lives at `plugins/feature-dev` in `claude-plugins-official`, the GitHub repository that holds Anthropic's own plugins for Claude. The plugin provides a structured workflow of 7 phases for building new features. Within that workflow, specialized agents handle three kinds of work: codebase exploration, architecture design and quality review.

Marisol would start it with the plugin's command and a description of her feature:

```bash
/feature-dev Add a waitlist for full classes
```

The command then takes her through the seven phases interactively.